**Q: Do we have to write our own collector to get Claude events into our SIEM and data lake?**

No. Brava Security ingests the Claude activity feed through the Claude Compliance API and routes it into your existing SIEM (security information and event management system), data lake, and archive, with no custom collectors. The data is searchable for investigation, so a single feed powers monitoring, insider risk, retention, and governance. What the activity feed contains depends on the product. For Claude Enterprise it covers user logins, admin actions, and configuration changes. For Claude Platform it covers admin and system events, such as member changes and API key creation, plus resource events, such as file creation and downloads. The Brava Security setup guide explains how to connect it.